**Q: I'd like `claude-opus-4-8` as the backup for `claude-opus-5-5` with the cache credit. What's the smallest working shape in Python?**

One helper and one condition are enough. This uses the Anthropic Python SDK and fallback credit, a Messages API beta:

```python
client = anthropic.Anthropic()
messages = [{"role": "user", "content": "How do I prevent buffer overflows in C?"}]

def send(model, messages, token=None):
    return client.beta.messages.create(
        model=model,
        max_tokens=1024,
        cache_control={"type": "ephemeral"},
        messages=messages,
        fallback_credit_token=token or anthropic.omit,
        betas=["fallback-credit-2026-07-01"],
    )

response = send("claude-opus-5-5", messages)
details = response.stop_details
if details and details.type == "refusal":
    response = send("claude-opus-4-8", messages, details.fallback_credit_token)
print(response.model)
```

Routing both calls through `send` keeps the requests matched and puts the beta on each. `anthropic.omit` drops the parameter on the first call and on any refusal that has no token. The retry must go out within 5 minutes, and `response.model` shows which model answered.